About $0.20, or 20 spArks, is the cost of an agentic timestamp for creative work on spArxx.io, the zero-knowledge blockchain timestamping service whose connector appears in the Claude marketplace and works with Claude or any MCP-enabled AI agent. The company calls this figure "the lowest rate on the platform" in its marketplace listing.